Response accuracy and response relevance sound alike but test different things in a Claude customer support chatbot. Accuracy asks whether the general company and product information given to the user is correct, based on the information provided to Claude in context, and its target is 100 percent for this introductory information. Relevance asks how well a response addresses the customer's specific question or issue, and its target is 90 percent or above. Relevance is rated over a set of conversations, with LLM-based grading used for scale.